**Q: I assumed Agent Skills only work inside one vendor's tool. Is there somewhere I can check which agent products can actually use a skill I write?**

Agent Skills is an open standard, so the format isn't tied to a single tool, and there is a page made for this check. The Agent Skills documentation has a Client Showcase at https://agentskills.io/clients, which lists agent products that support the Agent Skills format. A "client" in that page's title means an agent product with support for the format. To find out whether a particular agent works with Agent Skills, open the Client Showcase and look for its name among the products listed there.